A graduate who has just accepted a job on a hedge fund's quant desk asks a friend in the industry what working alongside an AI system looks like in practice. He pictures a chat window and not much else.

Anthropic's guide "The AI Investment Firm" describes something broader. According to the guide, quantitative researchers work with Claude Code against their firm's internal libraries and backtesters, the tools that test an idea on historical data. They also hand Claude Code papers to replicate. And they increasingly run fleets of agents that generate signals, implement them, and score them. The guide presents that last pattern as a growing one rather than something every desk already does. For the new hire, the picture covers three kinds of activity: coding with the firm's own tools, reproducing published research, and running groups of agents.